**Question:** There's still a `tunnel-setup` Secret in our cluster from the original MCP tunnel install (Claude Enterprise, Helm). How do I load the new setup token for the CA replacement?

**Answer:** Delete the existing Secret and create it again. When you replace a certificate authority (CA) that setup created, an Owner creates the token under **Setup tokens**, and you paste it at the prompt:

```bash
kubectl -n mcp-tunnel delete secret tunnel-setup --ignore-not-found
(
  printf 'Setup token: '; read -rs TOKEN; echo
  [ -n "$TOKEN" ] && printf %s "$TOKEN" |
    kubectl -n mcp-tunnel create secret generic tunnel-setup \
      --from-file=setup-token=/dev/stdin
)
```

The subshell creates the Secret only when the token is non-empty. Success looks like `secret/tunnel-setup created`. Substitute your install's name if it isn't `mcp-tunnel`.